**The code execution tool on the Claude API: an introduction**

The code execution tool gives Claude a secure, sandboxed container in which it can run Bash commands and create, edit and manipulate files, including files of code that it writes itself. With those abilities Claude can analyze data, produce visualizations, carry out complex calculations, issue system commands and work through uploaded files, all inside the API conversation.

A request selects the tool by its `type` string, which names a version. Three versions are current, and each one builds on the one before:

1. `code_execution_20250825` provides Bash commands and file operations.
2. `code_execution_20260120` keeps those and adds two things: REPL state persistence, and programmatic tool calling from within the sandbox, meaning that code running in the tool can call the request's other tools.
3. `code_execution_20260521` runs on the same runtime as `code_execution_20260120`. What changes is the tool description, which informs Claude that each Python cell in programmatic tool calling has a 90-second wall-clock limit, so that Claude can budget cells that run long.

Every model that supports code execution accepts all three type strings. Accepting a string and offering every feature behind it are different matters, though: on Claude Haiku 4.5, programmatic tool calling and REPL state persistence are unavailable, and the two newer versions act like `code_execution_20250825`.

No `anthropic-beta` header is needed for any of the three versions. The legacy code execution beta headers are still valid opt-ins, so a request may carry one, but none of the current versions depends on it.